Access Records is the button a user clicks in HealthEx setup after reviewing their complete list of providers. HealthEx then retrieves the health records in the background and prepares them for use in Claude, which takes 10-30 minutes depending on their type and size. The user's last action is clicking Finish and Return to Claude. An email arrives once the records are connected. The HealthEx connector is available to Claude Pro, Max, and Ultra users in the United States.